**Filling in our dependency inventory. For `claude-haiku-5-5` I need three cells: lifecycle status, launch date, end-of-life date.**

For status, enter "Active (latest)". For launch date, Claude Haiku 5.5 was released on October 7, 2026.

The third cell needs more care, because what Anthropic gives is a lower bound and not a scheduled shutdown: retirement will come no sooner than October 7, 2027. Write it as "not before October 7, 2027" so that colleagues don't read it as a fixed end-of-life day. The commitment covers at least one year from release. When you refresh the inventory, check Anthropic's "Model deprecations" page, which tracks lifecycle status and retirement commitments for every Claude model.